**Which call events does the Zoom plugin's Smart Embed bridge example actually handle, and what does it do with the others?**

It handles four. The Smart Embed postMessage Bridge Pattern, part of the partner-built Zoom plugin in anthropics/knowledge-work-plugins, passes `zp-call-ringing-event`, `zp-call-connected-event`, `zp-call-ended-event` and `zp-call-log-completed-event` to one function, `handlePhoneEvent`. Any other type lands in a `default` case that does nothing. In this code, `payload` is the `event.data` of the incoming `window` message:

```javascript
switch (payload.type) {
  case 'zp-call-ringing-event':
  case 'zp-call-connected-event':
  case 'zp-call-ended-event':
  case 'zp-call-log-completed-event':
    handlePhoneEvent(payload);
    break;
  default:
    break;
}
```

The empty default fits the example's operational note that a dispatcher for Zoom Phone Smart Embed events should stay tolerant of new event types.